**Practice exam: Claude Admin API resources, with answer key**

**Question 1.** Match each ID prefix with its role in Workload Identity Federation: `fdrl_`, `svac_`, `fdis_`.

*Answer.* `fdrl_` marks a federation rule, which maps issuer tokens to service accounts and scopes. `svac_` marks a service account, the non-human identity that federation tokens and service account keys act as. `fdis_` marks a federation issuer, an OIDC identity provider registered so that its tokens may assert workload identity for the organization.

**Question 2.** An engineer holds a Console Admin API key and wants to register a federation issuer. Is the key enough?

*Answer.* No. The issuer, rule and service account endpoints all require an access token with the `org:admin` scope.

**Question 3.** On which platform does attaching a customer-managed encryption key (CMEK) to a workspace validate it?

*Answer.* Claude Platform on AWS, where `/v1/organizations/external_keys` supports register, get, list, update and delete.

**Question 4.** How does Claude Models on Google Cloud (Anthropic managed) differ?

*Answer.* The path is the same, with create, get, list, update and delete. To verify and attach the key, you follow the CMEK setup for Google Cloud KMS.

**Question 5.** A script calls `/v1/organizations/usage_report/messages`. Which API is that, and can it run on Claude Models on Google Cloud (Anthropic managed)?

*Answer.* It is the usage endpoint of the legacy Usage and Cost API, and it is callable on that platform.

**Question 6.** Which endpoints on the Google Cloud platform get OpenTelemetry traces into an observability platform?

*Answer.* Those of the telemetry destinations API.